The statement-auditor component, included in the Statement Auditor plugin in the Claude marketplace, audits a batch of pre-generated LP capital-account statements against the fund NAV pack before distribution. It ties out balances, allocations and fees, and it flags discrepancies. The plugin's listing says to use statement-auditor as the final check.